# Tracing one error through three positions in an async call

A developer's custom tool `find_helpers` on the Claude Messages API can return `tool_reference` blocks, and the developer tries to run it as an async tool. The same 400 error, ``a `tool_result` that holds a `tool_reference` block``, can arise at three points in the call's life. The underlying rule is that a call returning these blocks accepts a single result, so neither a running result (`status: "running"`) nor a late result (one following an earlier result of the call) may hold one, even alone.

**Position 1: the first result.** Hold the result back until `find_helpers` has finished. Send one final result whose `content` has only the `tool_reference` blocks. Adding a sentence of explanation next to them swaps this error for `cannot be mixed with other content`.

**Position 2: a progress update.** Take the blocks out, and then check what remains:
1. If the result has no other content, delete the result.
2. If deleting it empties the `user` message, don't send the request. Send the call's next result when it's ready.

**Position 3: the late result that ends the call.** Take the blocks out here too. If no `content` is left, add a short text saying how the call ended, such as "Search finished."

**The catch in positions 2 and 3.** Whatever is removed doesn't reach Claude. If Claude might need the blocks, turn this call into an ordinary call instead: once it has ended, replace its first result with one final result holding only the blocks, and remove its late results. The change is limited to this call. Other calls can remain async, and the wait tool stays in `tools`. The edit invalidates the prompt cache from the first edited message on.